`hash`, `version`, and `stamp` are fields of a resource entry in `claude-lock.json`, the lockfile of `ant apply` (`ant` CLI 1.30.0 or later). `hash` fingerprints what the command last sent, letting a later run detect an edited file. The other two catch edits made to Claude API resources outside the files. For an agent or skill, the recorded version is compared with the current one. For any other resource, the comparison uses the `updated_at` timestamp recorded in `stamp`.